"Switch this over to opus" gives a model line but no release number. On the Claude API, that unversioned word resolves to the same model as "opus 5.6", which is Claude Opus 5.6 with the ID `claude-opus-5-6`. A developer using the Python SDK can look the model up in the Models API to see its display name and capabilities:

```python
m = client.models.retrieve("claude-opus-5-6")
m.display_name
m.capabilities
```